Work that a Claude Desktop user did with one inference provider can reach a different one after a move to the Enterprise Admin Console. Continuing an old chat, task, or Code session sends it to the provider that the console assigns. Chats and tasks are also sent when Claude reads them from a separate conversation. New conversations carry the migrated memory and instructions to that provider, and a scheduled task that arrived turned on uses it at the next scheduled run. This applies to work brought over by automatic import, the **Automatically import earlier third-party sessions** switch.